An online seller of running socks wants to know which colors and sizes sell best, and how much profit each one leaves after the cost of making it.

The first half of the question fits Shopify. The report-builder skill in Anthropic's small-business plugin treats Shopify as the best source for anything grouped by product. It supplies orders, SKU-level revenue (revenue per individual stock item), variant performance, fulfillment status and refunds.

The second half needs more data. COGS, the cost of goods sold, usually is not in Shopify, so the skill says margin metrics need QuickBooks or an uploaded cost file. The seller can get sales by color and size from Shopify alone, but a margin figure requires connecting QuickBooks or uploading a file of product costs.